An application inside a VPC can reach Claude Platform on AWS through an interface VPC endpoint placed in the same AWS region as its workspace. If the workspace is in `us-east-2`, the endpoint is created against this service name:

```text
com.amazonaws.us-east-2.aws-external-anthropic
```

Other regions follow the pattern `com.amazonaws.{region}.aws-external-anthropic`. The AWS service that provides this connection is AWS PrivateLink.